**Q: If Zocks is connected, I figure `/pre-meeting` reuses the Zocks-generated agenda as the Proposed Agenda. True?**

It isn't. The `/pre-meeting` skill in the Claude for Financial Advisors plugin has Claude write the prep doc's Proposed Agenda section itself, working from the data gathered for the client review. The skill tells Claude never to call a Zocks-generated agenda or prep a substitute for that section, and the same goes for Zocks's Default Prompts. Zocks, the skill's example of a meeting-intelligence tool, serves as a source of meeting notes for the prep doc, while the agenda remains the skill's own output.